**Worked example: mapping one product's Claude thinking across three platforms**

A team runs a debugging assistant on the Claude API and plans to offer it on Claude Platform on AWS and on Microsoft Foundry as well. The assistant depends on thinking, the feature that lets Claude work through a problem before it answers. One part of the product calls the Messages API, and another part is an agent in Managed Agents.

*Step 1: check the model.* Every Claude model supports thinking, so no model choice removes the feature. Models differ in their default and in the `thinking` values that they accept, so the team checks both for the model it deploys.

*Step 2: check each platform.* Claude Platform on AWS matches the Claude API: thinking works with all models through the Messages API and through Managed Agents. Claude Models on Google Cloud (Anthropic managed) is the third platform in that group. Microsoft Foundry belongs to a second group, with Amazon Bedrock, Amazon Bedrock (bedrock-runtime) and Claude Models on Google Cloud (Google managed). For those four, thinking covers all models, and the Messages API is the only API listed for it.

*Step 3: decide who configures thinking.* The agent needs no setting, because Managed Agents keeps thinking on at all times and chooses the configuration itself. An agent definition has no `thinking` field to fill in. The Messages API calls get thinking by default, and on a model where it starts off, the request sets `thinking` to enable it.

*Result.* Both parts have thinking on Claude Platform on AWS. For Microsoft Foundry, the team plans its thinking work around Messages API requests.